A developer who wants to see how a driver for Claude's browser toolset fits together, without reading a full production system, can study a few hundred lines that operate a single Chromium tab through the Chrome DevTools Protocol (CDP). Only five tools of `browser_toolset_20260801` are implemented there, because the aim is to illustrate the interface rather than to ship production code. This minimal example, offered in Python and in TypeScript, is the Browser Toolset Quickstart, found under `browser-toolset` in the anthropics/claude-quickstarts repository on GitHub.